A product lead wonders why a library approved last year for the company's hosted service needs another look now that the same code will go into a desktop app. The `oss-review` skill, part of the ip-legal plugin in Anthropic's claude-for-legal repository, explains the reason: the same library carries different obligations depending on how the software is delivered. It calls this deployment model the single most important input after the license list.

Claude is told to ask which of four models applies. SaaS or hosted service means users access it over a network and nothing ships to them. Distributed binary means compiled code ships to users, such as a desktop app, mobile app, on-prem server or CLI tool. Internal only means it stays inside the company. Embedded or firmware means it ships in hardware or as closed-system firmware. The skill has Claude flag the model in the output memo.